Before running adapted agent code in an account with real workloads or data, check its IAM policies, the allowlist of commands the agent may run, and the gates that verify tests, measuring each against your own threat model. This advice comes from the README of the Long-Horizon Coding Agent Demo, the archived anthropics/riv2025-long-horizon-coding-agent-demo repository, which describes its code as a place to start rather than a template ready for production.